The "value datum pattern" is the ASM shape in which a measurement field is a dict containing a `value` key, sometimes with a `unit` key. The `flatten_asm` function in the instrument-data-to-allotrope flattening guide (bio-research plugin, anthropics/knowledge-work-plugins) writes `value["value"]` to a column named by replacing hyphens with underscores, and adds a `{col}_unit` column when a unit is present. Any other field is copied unchanged under its underscore-converted key:

```python
for key, value in meas.items():
    if isinstance(value, dict) and "value" in value:
        # Value datum pattern
        col = key.replace("-", "_")
        row[col] = value["value"]
        if "unit" in value:
            row[f"{col}_unit"] = value["unit"]
    else:
        row[key.replace("-", "_")] = value
```